A verdict from an LLM judge can state a clear decision and still fail to parse as XML. That happened when Claude 3.5 Sonnet graded an answer about XML tags in prompts: it wrote `<is_correct>true</is_correct>`, but the text of its explanation mentioned `<thinking>` and `<answer>` as literal, unclosed tags. The recorded end-to-end evaluation in the Claude Cookbook guide "Retrieval augmented generation", published July 2, 2024, logged this message on that verdict:

```
ERROR:root:XML parsing error: mismatched tag: line 13, column 2
```